A small skincare brand has two marketers. One lives in a terminal and scripts everything; the other works only in a browser tab and has no interest in installing software. Both want to use the same ad-creation service from an AI assistant.

QuickDesign serves both of them, because it ships two paths into one backend. The CLI path is the `quickdesign` binary installed on the user's own machine, and it works in Claude Code, Claude Desktop, terminals and scripts. The MCP path is a Remote HTTP MCP server hosted at this address:

```
https://app.quickdesign.io/api/mcp
```

That server works in claude.ai on the web, in Claude Desktop's connector UI and in any other MCP-aware client, and it needs no local binary. The scripter installs the CLI, while the browser-only colleague adds the URL as a connector.